# Incident review: clipped replies and a spinner that never stopped

**System.** A support console built on Claude Managed Agents (beta, header `managed-agents-2026-04-01`). On the session event stream, reply text normally arrives as a buffered `agent.message`, sent only once the model request behind it has finished. To show words sooner, the console turned on event deltas: the `event_start` and `event_delta` events that preview a reply while the model is still writing it.

**Symptom one: saved replies ended mid-sentence.** The console joined the `event_delta` fragments and wrote the result to its conversation table. Previews are best-effort, and deltas can be shed under load. The guarantee is narrower than the team assumed: fragments concatenated in arrival order for one `(event_id, index)` pair form a prefix of `content[index].text` in the buffered event, and that prefix may be shorter than the full text.

*Fix:* the table is now written from the buffered `agent.message`, which is the authoritative record. Delta text is painted on screen and never stored.

**Symptom two: the typing spinner ran forever.** The console cleared its spinner only on `agent.message`. When a turn errors or is interrupted, that event might never come.

*Fix:* the console also listens for `span.model_request_end`, which arrives even in those cases. On that event it closes any preview still waiting for its buffered message, since no more deltas will follow for it.

**Mitigation during the incident.** The team shipped a build that skipped `event_start` and `event_delta` entirely. Replies appeared all at once instead of gradually, and nothing was lost, because a client that ignores previews still receives a complete, correct stream from the buffered events.